A summer science camp runs two codebases: a Ruby generator for daily number facts and a PHP enrollment form. Both have field names that need a hint. Should `reason` cover history or mathematics? Is `age` counted in years?

Structured outputs on Claude Platform, the stable feature that shapes Claude's reply with a JSON schema, allows a description on each field. The syntax depends on the SDK. Ruby uses the `doc:` keyword inside an `Anthropic::BaseModel` subclass:

```ruby
optional :reason, String, doc: "why is this number mathematically significant?"
```

PHP uses the `description` argument of the `#[Constrained]` attribute, on a property of a class that implements `StructuredOutputModel`:

```php
#[Constrained(description: 'Age in years')]
public int $age;
```

In the PHP SDK, `description` is one of the arguments sent in the schema, so the hint travels with the field. A developer moving between the two codebases needs `doc:` in the Ruby files and `description:` in the PHP ones.